Unwanted background music and invented subtitles are two failure modes that the QuickDesign skill lists for Sora 2 Image-to-Video (`sora2-i2v`). The line `No music score.` addresses the first: although the model's native audio has a less aggressive music bed than Seedance, it can still add one. The line `No subtitles or on-screen text.` addresses the second, a subtitle hallucination that the skill says Sora 2 shares with Seedance. The skill is published in the anthropics/claude-plugins-community repository.